Visitors to a theme park type everything into one help box: lost items, ride height rules, annual pass renewals, restaurant bookings, group sales. The developer of this Claude support chatbot wonders whether incoming messages should be sorted by topic first.

Incredibly varied tasks are the condition under which a separate intent classifier is worth considering. An intent classifier determines what the customer is asking for and routes the initial query accordingly, toward a specialized conversation. The cost is an additional call to Claude, which can increase latency.

Because the classifier adds a layer to the architecture, the park's developer first considers the less exhaustive options: optimizing prompts through prompt engineering and adding tools. If the spread of tasks still calls for routing, the extra call and its possible delay belong in the plan.